**Slicing a memory store's audit trail by origin, kind and time**

Questions about changes to a Claude Managed Agents (beta) memory store tend to take three forms. "Which changes are linked to this API key or that session?" is answered with `api_key_id` or `session_id`. "Which changes were deletions?" is answered with `operation` set to `deleted`, the alternatives being `created` and `modified`. "What changed between two moments?" is answered with `created_at_gte` and `created_at_lte`. Each of these is a filter on the endpoint that returns memory versions, the immutable snapshots of each mutation: ListMemoryVersions, at `GET /v1/memory_stores/{memory_store_id}/memory_versions`.